**Q: Managed-auth users plus individual-auth users should equal a connector's total users, right? My numbers don't reconcile.**

They aren't meant to. In Get Connector Usage results (`GET /v1/organizations/analytics/connectors`, a beta Claude API endpoint for Claude Enterprise organizations, `read:analytics` scope), `managed_auth_distinct_user_count` and `individual_auth_distinct_user_count` are independent counts, not a partition. The first covers Enterprise Managed Auth, the organization-managed credential provisioned through your identity provider, and the second covers a user's own credential. Someone whose requests that day used both kinds of credential counts in both fields. Someone whose requests used no stored credential counts in neither. For the number of distinct users who used the connector, read `distinct_user_count` rather than adding the two.